Adopting a top-level setting from a recent Claude Code release in a Claude apps gateway policy takes a specific order: upgrade the gateway first, then add the key, then try the policy on a single client before wider rollout. Adding it first can stop the gateway at boot as an unrecognized key. The cause is that policy validation relies on the settings schema shipped with whichever gateway version is installed.